**Where does preserved thinking work with Managed Agents?**

Three platforms list it: the Claude API, Claude Models on Google Cloud (Anthropic managed), and Claude Platform on AWS. The first two cover all nine supported models, while Claude Platform on AWS covers seven and omits Claude Mythos 5.2 and Claude Mythos 5.1.

Both Amazon Bedrock offerings, Claude Models on Google Cloud (Google managed), and both Microsoft Foundry hostings list preserved thinking for the Messages API only. The feature determines which thinking blocks from earlier turns the model can use, and in Managed Agents it is always on for the models that support it.